**Where do the Agent Proxy CA certs go on a runner VM?**

A Claude Code self-hosted runner has to trust the certificate authorities (CAs) of the self-hosted Agent Proxy, which is in public beta. In the example setup for Debian or Ubuntu on x86-64, go to the folder on the VM that holds the two CA files and copy them into place:

```bash
sudo install -D -m 644 -t /usr/local/share/ca-certificates/agent-proxy interception-ca.crt serving-ca.crt
```

Copying is only half of the job. Next, as root, run the commands from the `RUN` line that adds the Agent Proxy CAs to the runner image. That step creates `/etc/ssl/agent-proxy-cas.pem`, the file that the example runner unit sets as `NODE_EXTRA_CA_CERTS`.